In a fantasy game, Claude plays the dungeon master and issues several actions per turn: move a monster, roll damage, update the map. Each is a strict tool (`strict: true`), whose input must match a schema. A tester reports a turn where only the move appeared, and the streaming interface kept waiting for the second action's block to close.

That pattern fits `schema_enforcement_failed`, a Claude API stop reason on models later than Claude 5.5. When a strict tool call doesn't match its schema, it is left out of the response together with every call after it. Calls that came earlier, like the move, can stay. On a stream, the block of the mismatched call can stay open, so the interface should watch the `message_delta` event for the stop reason. The game discards the response, runs none of its calls, and sends the request again.